**What does a request need before any token exists?**

Nothing has paused yet when a turn begins, so the opening request has no token to send. It only declares that the API may pause this turn and hand a token back. Two pieces make that declaration: a body field with the type `enabled` and a beta header. In Python:

```python
from anthropic import Anthropic

client = Anthropic()

with client.beta.messages.stream(
    model="claude-opus-5-6",
    max_tokens=32768,
    messages=[{"role": "user", "content": "Write a long handbook on query planning."}],
    resumption={"type": "enabled"},
    betas=["resumption-2026-10-08"],
) as stream:
    first = stream.get_final_message()
```

Together, `"resumption": {"type": "enabled"}` and the `resumption-2026-10-08` header start a turn with Resumable Messages, a Claude API feature in beta.